A new quality technician wonders why Claude keeps pressing her to name the exact specification a casting failed, when the defect is plainly visible in the photo she attached. The answer is in the requirement-citation reference of the ncr-writeup skill, part of Anthropic's Claude for Manufacturing plugin. A citation is the pointer from a nonconformance record to the requirement the part missed, and the reference calls leaving it out "the single most common way a nonconformance record is written badly."

The reference also gives its reason for being strict: a quality manager reads the citation before reading anything else in the record. When her report reaches the manager's desk, the citation is the first field the manager will look at, which is why Claude treats it as something she cannot skip.